**Q: I keep staring at a blank LinkedIn box. Does the Common Room plugin have some kind of recipe for what to say?**

It does. The formats guide in the Common Room plugin's compose-outreach skill structures a LinkedIn message in three pieces. First comes a personal acknowledgment of what the sender noticed about the recipient. Next is one brief sentence on why the sender reached out. Last is a soft invitation to connect or respond. The guide gives this example, with bracketed placeholders:

> Saw your post about [topic] in [community] — our team has been thinking about the same problem. Would love to share what we've learned. Open to a quick chat?

The whole message stays within the guide's 300-character maximum.